**Q: Quickest way to export transactions from TRES Finance? And if I filter in the UI first, the export keeps those filters, right?**

Right, it keeps them. The report to use is the Transaction Ledger, whose API type is `BASIC_RAW_TRANSACTIONS`. The TRES Finance report catalog, which belongs to the `tres-report-advisor` skill in the TRES Finance plugin for Claude Code, calls it the lightest and fastest transaction export. The catalog also notes that it respects UI filters applied before export, so set the filters first and then export. The Transaction Ledger is in the Transaction Reports category and has a single tab, raw_data.